"Building AI agents for startups", published by Anthropic, names three capabilities that a startup should incorporate from the start when building agents for larger challenges. The first is to build with modularity. The second is to make agent decisions visible. The third is to keep humans in the loop where it matters. Anthropic says that building these bigger systems successfully requires having all three in place from the beginning.